Claude Cowork is now just Claude, according to an announcement from Anthropic. The stated reason is that users don't have to choose where to get work done. At the time of the announcement, the update was rolling out to Pro, Max, and Ultra plans, with more plans to follow. Anthropic said users on a different plan would be walked through the update in the product.